**Updating a Claude Tag runbook**

A Claude Tag runbook, the team's set of standing answers for a Slack channel, is updated wherever it lives. Edit the document, edit and save the **Channel instructions** field on the channel's Configure page, or merge a pull request in the skills repository (the git repository attached to the channel). Whichever route you take, check the changed answer in a fresh thread. A thread already underway keeps the instructions and skills it started with.